Before adding a model to a multi-model route on the Claude API, check whether it can take system messages placed partway through `messages`. Support covers only the models named on the Mid-conversation system messages page, and Claude Sonnet 5 is an example of a model that isn't named. An unlisted model does not accept mid-conversation `role: "system"` messages, and the same limit applies to the features that come with them: `tool_addition`, `tool_removal` and `clear_at`.